**The `resources` array of a Managed Agents session**

`resources` is a field of the session returned by the Claude API's beta Get Session endpoint. Each entry has an ID beginning with `sesrsc_` and a `mount_path`. The example shows two types: a `file` with a `file_id`, and a `github_repository` with a `url` and a `checkout`.

```json
"resources": [
  {
    "id": "sesrsc_011CZkZBJq5dWxk9fVLNcPht",
    "created_at": "2026-03-15T10:00:00Z",
    "file_id": "file_011CNha8iCJcU1wXNR6q4V8w",
    "mount_path": "/uploads/receipt.pdf",
    "type": "file",
    "updated_at": "2026-03-15T10:00:00Z"
  },
  {
    "id": "sesrsc_011CZkZCKr6eXym1gWMPdQiu",
    "created_at": "2026-03-15T10:00:00Z",
    "mount_path": "/workspace/example-repo",
    "type": "github_repository",
    "updated_at": "2026-03-15T10:00:00Z",
    "url": "https://github.com/example-org/example-repo",
    "checkout": {
      "name": "main",
      "type": "branch"
    }
  }
]
```